**New to coding agents: should my prompt say whose repository it is?**

*It seems like irrelevant background to me, so I left it out.*

For Claude Fable 5.2, it's relevant. What the prompt says about code ownership affects how the model treats the codebase. Anthropic tested this on small coding tasks. When a prompt said nothing about who owns the code, Claude Fable 5.2 tended to do two things: it added to the existing structure, and it reported nearby problems instead of fixing them. A prompt that is silent on ownership can therefore get you a note about an adjacent defect, with the defect still in place. Say who owns the code in your prompt.